Two engineers at a climbing gym software vendor each try to verify a Claude Enterprise MCP tunnel release with cosign, the tool used for release verification, and each gets a different error. Neither may install or run the chart or image until verification passes.

The first sees `tuf refresh failed`. She either allows the connection to `tuf-repo-cdn.sigstore.dev` or runs the verification from another machine.

The second sees `no signatures found`. He has three things to check: that cosign is version 3 or later, that the address is the public one on `us-docker.pkg.dev`, and that the digest matches the MCP tunnel releases list. He then verifies again. If `no signatures found` persists after those checks, or a different error appears, the next step is the Anthropic account team.